**A customer's second profile is refused**

With Claude Platform OAuth linked billing in beta, a customer's organization may already be tied to your app by a different user profile. Search platform.claude.com/customers/user-profiles for one of theirs marked **Linked**. Finding it leaves two choices: use it for billing, or unlink it and rerun approval with the rejected profile. Finding nothing suggests the person picked another customer's organization, so repeat approval and ask them to verify their selection. These steps apply to `user_profile_already_linked` when its description starts `This organization already has an active connection`.